**Q: Isn't Claude's code execution tool Python-only? I need shell commands, so I was about to rule it out.**

That limit applies to the legacy version, `code_execution_20250522`, which supports only Python. Later versions of this Claude API server tool do more:

- `code_execution_20250825` adds Bash and file operations.
- `code_execution_20260120` adds programmatic tool calling from within the sandbox.
- `code_execution_20260521` discloses the per-cell time limit in the tool description.

Shell commands arrived with `code_execution_20250825`, so moving off the legacy type addresses your need. The 2026 versions are capability-keyed: new and old are both current, and you pick one depending on whether you want what it adds. The three non-legacy versions need no beta header, and supported models vary by version.